**What will Claude do without prompting me if I leave a Claude Code /ship watch in auto mode?**

A watch is Claude's continuing work on your pull request, started after `/ship`'s review or by `/steward`. In auto mode, Claude can act on the review findings that it judges to be problems and post a single comment summarizing its review, all without asking. It can push commits to your branch and merge the base branch into yours, for instance to clear conflicts. It can work on failing checks and, on most code hosts, re-run the failed ones. It can also answer review comments, resolve threads, and, on GitHub, re-request reviews.

In Manual mode and `acceptEdits` mode, Claude waits at each prompt.